**Semantic search on the incident ID "INC-2023-Q4-011"**

Semantic search, which matches on meaning, can fail when a retrieval-augmented generation (RAG) query targets a specific identifier. It may return sections that are semantically similar but don't contain the term. Anthropic's Claude with Google Cloud's Vertex AI course shows this with the incident ID "INC-2023-Q4-011". The wanted results were the Cybersecurity and Software Engineering sections of a document, but semantic search returned Cybersecurity and Financial Analysis.